A recipe-planning chat app ran smoothly on Claude Haiku 4.5. Its backend rewrites the first user message every turn to refresh the pantry list, then replays the whole conversation, including `thinking` blocks. After a move to Claude Haiku 5.5, some requests fail with a 400.

The cause is the preserved-thinking prefix check, which verifies that the conversation before a replayed `thinking` block is unchanged. Claude Haiku 5.5 runs it and Claude Haiku 4.5 doesn't, so the old habit of editing history was harmless until now. On Claude Haiku 5.5, the observed result of an edit depends on `prefix_mismatch_behavior`:

- `"error"`: the request returns a 400.
- `"drop_block"`: the affected blocks are dropped with reason `prefix_binding_mismatch`.
- Field unset: a `thinking_mismatch_allowed` entry records the failure.

The app avoids all three outcomes by leaving earlier messages untouched and appending each pantry update after the existing history.